The Journal access category in the Bio-Research plugin, found in Anthropic's anthropics/knowledge-work-plugins GitHub repository, uses the placeholder `~~journal access` to mean whichever journal tool the user connects. Wiley Scholar Gateway is the MCP server included for it. Elsevier and Springer Nature appear as the other options for this category.